A DevOps engineer writes a nightly script that launches Claude Code to tidy a repository. She wants a few standing instructions placed in the system prompt itself, and she has learned that project instruction files don't land there.

She is right: Claude Code delivers CLAUDE.md content as a user message after the system prompt. For instructions at the system prompt level, the tool is the `--append-system-prompt` flag, which she adds to the `claude` command in her script along with the instruction text. The flag is passed at launch, and that makes it a better fit for scripts and automation like hers than for interactive use. A colleague who works in the terminal by hand all day is better served by CLAUDE.md, which Claude reads at the start of every session.